The header of Gabriela's transcript dashboard is meant to show who ran each session, but the email line is blank every time. She has already filed a bug against her own JSON mapping.

Her mapping is fine. The dashboard calls the Compliance API's Retrieve local session messages endpoint, `GET /v1/compliance/apps/sessions/local/{local_session_id}/messages`. Alongside the messages, the response includes a `session` object describing the local session they belong to. Its `type` is `compliance_local_session`, and the documented example `id` begins with `clls_`. Within that object, `user.email_address` is always null on this endpoint, because the messages endpoint does not resolve email addresses.

Retrying or fetching another page won't fill the field in. Gabriela should drop the email line's dependence on this response and make her code accept null there. The `session` object's `user.id` is available if the header needs a user identifier.